The Claude Compliance API activity `org_claude_code_managed_settings_assignment_deactivated`, recorded when a group with an assigned Claude Code managed-settings profile is deleted, describes the assignment in three fields. `group_id` is the tagged ID (`rbac_group_...`) of the deleted group. `profile_id` is the tagged ID (`cmsp_...`) of the profile that was assigned to it. `rank`, an optional number or null, is the group's place in the ranked list of assignments, where 0 is first.